A member's ID tokens, along with access tokens for Azure AI or other APIs an Entra app has consent for, can be requested by a different Claude organization that the member authorizes and then sent to that organization's address. Tenant restrictions, which filter organizations at a proxy, reduce the exposure only for traffic using that proxy. Every Entra app with one particular redirect URI is affected, the one that Claude for Microsoft 365 requires on a Single-page application platform for Microsoft sign-in: `brk-multihub://pivot.claude.ai`.